**Want edit accept rate per language in Claude Code, split by who decided. Which labels?**

Use the OpenTelemetry metric `claude_code.code_edit_tool.decision`, which counts permission decisions for Claude Code's code editing tools. Besides the standard attributes it carries four that you need:

* `tool_name`: `"Edit"`, `"Write"` or `"NotebookEdit"`
* `decision`: `"accept"` or `"reject"`
* `source`, where the decision came from: `"config"`, `"hook"`, `"user_permanent"`, `"user_temporary"`, `"user_abort"` or `"user_reject"`
* `language`: the programming language of the edited file, such as `"TypeScript"` or `"Python"`

Group by `language` and `source`, then compare accepts with rejects. Files with an unrecognized extension land in `"unknown"`. Most Edit and Write calls refused by a `Read` or `Edit` deny rule aren't counted.